**Holding one team below the organization's Claude API limits**

Suppose a sandbox environment shouldn't be able to use the full throughput that a Claude organization has. Because a workspace takes on the organization's rate limits unless they are overridden, the sandbox would have the same values as the organization. An admin restricts it by opening the Claude Console and setting a lower cap for that workspace, which creates a workspace rate limit override. The Admin API's `workspaces.rate_limits.list()` then reports the overridden values.